Rosa owns a small furniture shop and pays for ads on Facebook and Instagram. She has several worries at once: the account has never been reviewed, some ads look stale, and she isn't sure the budget is spent sensibly. She wonders whether one add-on for Claude covers all of these.

Meta Ads Skills by PaidSync.ai, a plugin listed on the Claude marketplace, is aimed at this range of work. Its skills for Facebook and Instagram ads cover seven areas: account audit, creative fatigue, audience overlap, pixel and Conversions API check, campaign build, budget and bid review, and lead ads. Rosa's three worries match the account audit, creative fatigue, and budget and bid review skills. To get the plugin, she opens its marketplace listing and chooses "Add to Claude".